**OpenTelemetry export: SDK spans and API spans**

OpenTelemetry export, a beta since October 14, 2026, lets an observability platform trace Messages API requests and Claude Managed Agents sessions. Spans, the records that make up a trace, can come from two places. The Claude SDK emits them in seven languages: Python, TypeScript, C#, Go, Java, PHP and Ruby. The API supplies its own spans after an OpenTelemetry destination has been added in the Claude Console.